**Blocking unsandboxed command execution in Claude Code**

Administrators who want to stop Claude Code from executing commands outside its sandbox use the value `false`, not `true`, because the managed setting involved is named for what it permits: `sandbox.allowUnsandboxedCommands`. A separate key, `sandbox.enabled`, forces sandbox mode when it is `true`. Claude Enterprise Owners and Primary Owners can define both in the admin console's managed settings, which user or project settings cannot override. This example shows the two keys together:

```json
{
  "sandbox": {
    "enabled": true,
    "allowUnsandboxedCommands": false
  }
}
```